**Which Claude Code engine version will run on our SSH hosts? What decides it when Claude Desktop on 3P came from the offline installer?**

The Claude Desktop version decides it. In SSH remote sessions with the offline installer for Claude Desktop on third-party (3P), the installed Claude Desktop version determines the version of both programs on the host: the Claude Code engine and the remote server. For Linux hosts, those are the copies inside the installed package, which Claude Desktop uploads over SSH. That means the version to track is the Claude Desktop version on the connecting device. With `disableAutoUpdates` set, a different engine or remote server reaches your hosts only when you distribute a new installer.